`Anthropic` is the default export of `@anthropic-ai/sdk`, the TypeScript SDK package for the Claude API, and it is the class from which clients are built. Because it is a default export, the import statement has no curly braces. Setup runs in order: install the package with npm, import `Anthropic`, then construct a client with `new`. The resulting `client` is the object used for calls such as `client.messages.create`.

```bash
npm install @anthropic-ai/sdk
```

```typescript
import Anthropic from "@anthropic-ai/sdk";

const client = new Anthropic();
```